# Glossary: file terms for self-hosted Claude Managed Agents

**Files API.** The interface through which clients give files to an agent and collect the files that it writes. On a self-hosted Claude Managed Agents server it is in preview, and it stays off until the operator supplies a file store.

**File store.** The place where file contents are kept. It is either a bucket or a directory, and a directory is an option only for servers on one host.

**`backend`.** The setting that names the kind of file store: `s3` for Amazon S3, `gcs` for Google Cloud Storage, `azure` for Azure Blob Storage, or `directory`.

**File ID.** The identifier of an uploaded image or document. A client uploads the file once and uses the ID in an `image` or `document` block of any message, and the server then includes the file in the session's model requests. Later messages and later sessions can use the same ID with no second upload.

**Session resource.** A file attached to a session so that the agent can work with it in its sandbox. The server copies it under `/mnt/session/uploads`, which the agent can read but where it cannot alter the file.

**Copying.** The server's movement of files into and out of sandboxes. How it starts depends on where the sandboxes run:

- Docker Compose: it begins as soon as the Files API is on.
- Kubernetes: the operator turns it on as a further step, in addition to providing the store.
- Workers that the operator starts: these need some other way to move data in and out.